**I build Blazor apps with DevExpress components. Is there anything in the Claude marketplace made for that?**

Yes. DevExpress Blazor Components is a plugin in the Claude marketplace that bundles a set of DevExpress Blazor skills. Its listing names ten areas of coverage: AI Chat, charts, gauges, Grid, Treelist, Pivot Table, Scheduler, Combo Box, Ribbon and Toolbar. The marketplace files the plugin under two categories, Engineering and Code. Individual skills inside it are named for the component family they handle, for example `devexpress-blazor-grid` and `devexpress-blazor-charts`.